While a workspace's switch to your own bucket is still taking effect, Anthropic in one case retains no more of the workspace's data than its earlier arrangement allowed. Three conditions define that case in the Enterprise Frontier Safeguards (EFS) beta: the workspace is on Claude Platform, it already exists, and this is its first customer-owned bucket. The earlier arrangement must be Legacy Zero Data Retention (ZDR), and its level of retention holds until the change is in effect.